A paralegal at a small video studio learns that a platform pulled one of the studio's trailers after a copyright complaint, and the supervising attorney wants a formal response drafted to get it back online. The ip-legal plugin in Anthropic's claude-for-legal repository handles this through the counter mode of its takedown skill:

```
/ip-legal:takedown --counter
```

Counter mode drafts a DMCA counter-notice under 17 U.S.C. §512(g)(3), the document a subscriber sends when content was removed by mistake or misidentification. The skill first confirms the predicate, meaning the conditions that justify countering at all. It then drafts the notice with the §512(g)(3) elements. Before delivery it runs a "loud gate", a prominent warning with confirmations about perjury and federal jurisdiction. The result is a draft for attorney review, and the skill does not submit it.